Macaly Cloud, a plugin in the Claude marketplace, connects Claude to the hosting, databases and tools needed to build and run websites and web apps. According to its listing, the workflow starts with the user describing what they need. Claude can then create the site or app, save its data in a database, and publish it at a URL that the user can share.